**Releasing with `.apiKey`**

*My prototype works fine with `.apiKey`. Can I submit it that way?*

Don't. Anyone can pull a key out of a shipped app and make requests billed to your account, so `.apiKey` is for development only. In Claude for Foundation Models, the beta Swift package for Apple's OS 27 Foundation Models framework, the `auth:` parameter of `ClaudeLanguageModel` has two modes meant for release. `.appAttest` lets you ship with no back end, and `.proxied` sends requests through a back end you run, which adds the credential server-side.

```swift
// No back end
ClaudeLanguageModel(name: .sonnet5, auth: .appAttest(clientID: "clid_..."))

// Your own relay
ClaudeLanguageModel(
  name: .sonnet5,
  auth: .proxied(headers: ["X-App-Token": "..."]),
  baseURL: URL(string: "https://api.example.com/claude")!
)
```

Switch to one of them before release.